A wedding-planning app has two wishes for its agent. It should remember each couple's choices from one session to the next, and it should run on servers that the company already operates. The team buys Claude through AWS.

Claude Managed Agents is available on Claude Platform on AWS, including agents, environments, sessions, scheduled deployments, credential vaults, memory stores, webhooks, multiagent orchestration and self-hosted sandboxes. Memory stores match the first wish and self-hosted sandboxes match the second, but the two can't be combined on this platform. A session on a self-hosted environment cannot attach memory stores, and a session that includes one is rejected at creation.

To stay on Claude Platform on AWS with memory stores, the team runs its sessions on cloud environments, where they attach as usual. To have both, it can use first-party Claude Managed Agents, which allows memory stores on cloud and self-hosted environments.